**How to adapt a prior part's model in `rfq-to-quote` (Claude for Manufacturing)**

Step 7 of the `rfq-to-quote` skill in the Claude for Manufacturing plugin is the design step, and it has four paths. Paths C2 and A build a new estimating model from a drawing and from text specs respectively, and path C1, which is unverified, imports a customer's STEP file. Path B, covered here, reuses the Fusion model of an earlier part. It follows the "open, apply, save as new" sequence in `adapt-prior-model.md`, which the `design-space-explore` skill also uses. The sequence has not been run through the connector in the plugin's repository.

1. **The user opens the prior model.** Opening it from the hub by script is not verified.
2. **Read the open document without changing it.** Take its name, document reference, version number and any unsaved changes.
3. **Save as a new document.** Copy the model to a new name so that the copy becomes the active document. This happens before any parameter changes.
4. **Read back the active document's name.** Do this before the first write.
5. **Apply the parameter set.** The model regenerates against the new values in the copy only.
6. **Read the prior model's version again.** This read-only check follows the run and confirms that the version did not move. If it moved, the run stops.

Three prohibitions protect the prior model throughout: it is never saved, it is never edited in place, and it is never the active document while a write happens.